# Code Review: A First `run_prompt` for the Meal Plan Exercise

A learner in Claude Academy's "Claude with Amazon Bedrock" course submitted this Python function as the first attempt at a prompt that writes one-day meal plans for athletes:

```python
def run_prompt(prompt_inputs):
    prompt = f"""
    What should this person eat?
    
    - Height: {prompt_inputs["height"]}
    - Weight: {prompt_inputs["weight"]}
    - Goal: {prompt_inputs["goal"]}
    - Dietary restrictions: {prompt_inputs["restrictions"]}
    """
    
    messages = []
    add_user_message(messages, prompt)
    return chat(messages)
```

**Function shape: approved.** In the course's evaluation pipeline, `run_prompt` receives the inputs of a test case and should return the model's response. This version does both. It places values such as `prompt_inputs["height"]` into an f-string, starts an empty `messages` list, adds the prompt as a user message and returns the result of `chat(messages)`.

**Prompt wording: leave it alone for now.** "What should this person eat?" followed by four data lines is naive, and that is intended. The course recommends a simple first prompt because it establishes a baseline. Prompt engineering means improving a prompt you have written so that its outputs become more reliable and higher in quality, and the order is to write, evaluate, and only then apply techniques step by step.

**Before running: add grading criteria.** The course's `PromptEvaluator` class, which handles dataset generation and model grading, has a `run_evaluation` method whose `extra_criteria` argument guides the grading. For meal plans, pass this argument:

```python
extra_criteria="""
The output should include:
- Daily caloric total
- Macronutrient breakdown  
- Meals with exact foods, portions, and timing
"""
```

The prompt above asks for none of those three things, which points to possible changes once the baseline score is recorded.